# Worked Example: Applying the TechStart Inc GO, PAUSE and ABORT Conditions

TechStart Inc is an invented company whose plan to hire three senior engineers is analyzed, with sample figures, in `claude_agent_sdk/chief_of_staff_agent/output_reports/hiring_decision.md`. That file is a sample output report for the Claude Agent SDK chief of staff agent example in the anthropics/claude-cookbooks repository. According to its footer, the analysis drew on `hiring_costs.csv`, `burn_rate.csv` and `revenue_forecast.json`.

The report sorts its conditions into three tiers, reproduced here. MoM means month over month, runway is how many months the cash lasts, churn is customer loss, and Series B is a fundraising round.

**GO if:**
- July/Aug revenue growth >12% MoM
- Engineering Manager hired
- Series B conversations initiated
- Key engineer retention secured
- Cash remains >$9M

**PAUSE if:**
- Revenue growth <10% for 2 consecutive months
- Cash runway falls below 15 months
- Major customer churn (>5% single month)

**ABORT if:**
- Revenue growth turns negative
- Cash runway falls below 12 months
- Critical engineer resignation

Three hypothetical situations show how the thresholds read.

1. Revenue grows 13% in both July and August, cash stands at $9.4M, an Engineering Manager has been hired, Series B talks have started and key engineers are retained. All five GO conditions hold.
2. Revenue grows 8% in two consecutive months. Growth is below 10% but still positive, so this matches a PAUSE condition and not the ABORT condition on revenue.
3. Runway drops to 11 months. It has passed the 15-month PAUSE threshold and also the 12-month threshold in the ABORT list.

Together the tiers cover revenue growth, cash balance or runway, management hiring, fundraising progress, customer churn and key engineer retention.